**Q: I assumed find-leads in the Meerko plugin only gives me names, and that checking the email addresses is left to me. Is that right?**

No. The Claude marketplace listing for Meerko, an open-source tool for outbound B2B email, says that find-leads builds a lead list from your ideal customer and that the list comes with verified emails. A lead here is a potential business customer, and your ideal customer is the starting point that find-leads works from. Verifying leads' work emails is also among the functions that the listing names for Meerko as a whole. Like the plugin's other four components, find-leads uses the Meerko MCP server.